Moving an agent onto `claude-opus-5-6` from another model, while wanting a particular effort level, calls for stating that level in the Claude Managed Agents update to `POST /v1/agents/{id}`:

```json
{"model": {"id": "claude-opus-5-6", "effort": "high"}}
```

Without it, the changed `id` would reset the level to the new model's default. Had the `id` stayed the same, the stored level would carry over unmentioned. The field behind both outcomes is `effort`, the only exception to full replacement inside a supplied `model` object.